`org_sso_toggled` is the Claude Compliance API activity type that records an organization's SSO being toggled on or off. It is returned by `GET /v1/compliance/activities` as an `OrgSSOToggled` object. Its boolean `enabled` field says whether SSO login is enforced after the change: `true` means that it is enforced, and `false` means that it is not. The value describes the state following the toggle, not the state before it.